**How do I attach a workspace to a service account through the Claude API?**

Use the organization endpoint called "Add Workspace To Service Account". It is a POST request whose path contains the service account's ID:

```
POST /v1/organizations/service_accounts/{service_account_id}/workspaces
```

Replace `{service_account_id}` with the ID of the service account that should get the workspace. Check your credentials before you call it. The endpoint requires an OAuth access token carrying the `org:admin` scope, and it does not accept Admin API keys, so a script that authenticates with an Admin API key cannot make this call. A suitable token comes from running `ant auth login --scope org:admin` or from a workload identity federation rule.